Running a Claude Managed Agent on demand, or putting it through an eval run, happens in a session under the launch-your-agent skill's mapping, and the skill records the IDs in `IDS.env`. The software packages and network settings the task relies on are a different primitive, the environment. Each of the two has a dedicated endpoint at launch: the environment comes from `POST /v1/environments`, while the session comes from `POST /v1/sessions`.